`/create-docker-mcp-tunnel`, the command in Anthropic's mcp-tunnels plugin, finishes with two steps. "Start and verify" brings the container stack up and checks the proxy logs and the tunnel logs. "Call it from Claude" then shows the user how to reach the tunneled MCP server from two places: Managed Agents and the Messages API.